**`updated_at` doesn't move for status changes or deletions**

`updated_at` on a Claude Compliance API remote session (Claude Enterprise) tracks transcript activity, so neither a change of `status` nor a deletion advances it, and an `order_by=updated_at` poll reports neither. Rarely, the activity time is recorded late or never, and the poll then misses real activity without raising an error. Cover these gaps by listing every session in the default order from time to time. Transcript fetches are unaffected, since they don't depend on that time.